A graduate student writing about the history of AI-assisted programming wants an example of a company whose first experiments disappointed, along with the reasons.

Spotify supplies one. Niklas Gustavsson, Chief Architect and VP of Engineering at Spotify, told Boris Cherny on Office Hours that the company tried large language models (LLMs) on automated code migrations pretty much as soon as the early ones came along, in what he placed before Claude, around the "early GPT days." It did not work all that well, and he gave two causes. The models of that time weren't good enough. Spotify's method was also, in his words, "very naive": the team put the code in front of the model and tried to get it to one-shot the change, meaning to produce it in a single attempt. Over time both the models and Spotify's thinking improved.